**Q: Writing alerts for Claude's code execution tool. Can I lump `execution_time_exceeded` and `detection_timeout` into one "timeout" bucket?**

They describe different events and show up in different places, so handle them separately.

`execution_time_exceeded` is an error code. The Claude API returns it when an entire code execution tool call runs past the maximum execution time.

`detection_timeout` is a status message about a single Python cell. In programmatic tool calling, where sandboxed code calls your other tools, each cell is limited to 90 seconds of wall-clock time. A cell that overruns produces an ordinary code execution result with a non-zero `return_code` and `detection_timeout` in its output.

An alert that looks only for the error code will miss the cell-level case, which you find by examining the result's `return_code` and output.